**Q: The service I'm using with Claude Science offers both a connector and an API key. I've always used keys in my own scripts. Is there any real reason to pick the connector?**

Yes, choose the connector. In Claude Science (beta), use a connector whenever the service has one, because a connector doesn't put an API key in a place where code can read it.

The difference shows most clearly against keeping a key in a file on your own compute, such as a server or cluster you connected. Any code that can read that file, including a malicious package, could send the key to any site it can reach. That file approach is an option only when no connector exists and you accept the risk.